A technical writer named Tomás has been told that output B beat output A in a test of his two documentation skills. He wonders when anyone will look at the skills themselves, since the verdict he received names only a letter.

In the skill-creator plugin, that look comes afterward, from the Post-hoc Analyzer agent. It starts only once the blind comparator has determined a winner. The analyzer then unblinds the result, which means it examines the two skills and the two execution transcripts, the records of what the agent did while running each skill. The aim is actionable insight on two questions: what made the winner better, and how the loser can be improved. For Tomás, this connects the A-or-B verdict back to his actual instructions and to the runs they produced.